Noor's team shares a saved reviewer persona, a Claude Code output style named Code Reviewer. Today she is reviewing a login module and wants extra attention on tokens, but only for this one pass.

With the Claude Agent SDK, she leaves the Code Reviewer style active, via `/config` or settings, and calls `query()` with the `claude_code` preset plus `append`. In TypeScript:

```typescript
import { query } from "@anthropic-ai/claude-agent-sdk";

const messages = [];

for await (const message of query({
  prompt: "Review this authentication module",
  options: {
    systemPrompt: {
      type: "preset",
      preset: "claude_code",
      append: "For this review, prioritize: OAuth 2.0 compliance, token storage security, session management"
    }
  }
})) {
  messages.push(message);
}
```

The active style supplies the persona, and the appended text adds the focus areas for this review session. The saved output style is not modified, so her teammates' reviews are unaffected.